**Where does streaming fit among the latency fixes?**

*I'm ranking speed-ups for our Claude API product by risk. Could streaming or the thinking display make Claude worse at the task?*

Both belong to the group called request and display settings, together with caching. Levers in that group aim to shorten the wait, or the part of it that anyone sees, without changing what the model can do. Streaming and thinking display work mainly on perception: they change how long the wait feels more than how long it is. When nothing else sets your order, test this group first, ahead of loop and output changes and ahead of tradeoffs such as effort or model choice. Low risk does not exempt them from testing, so run your eval on them as well.